If a Claude Developer API key ends up in the wrong hands, two questions matter: for how long can it be used, and from where? The first is answered at creation time, by giving the key an expiration, a choice that can't be edited later. The second is handled by turning on a feature that restricts where the key works, called IP allowlisting, which is in beta.